**Workload Identity Pool for Claude Code GitHub Actions**

A Workload Identity Pool lets Claude Code GitHub Actions authenticate to Google Cloud's Agent Platform. Create it with a GitHub OpenID Connect (OIDC) provider whose issuer is `https://token.actions.githubusercontent.com`, and add an attribute condition that limits the pool to your repository. Then create a dedicated service account, give it a custom role holding only `aiplatform.endpoints.predict`, and allow the pool to impersonate it. Two values become repository secrets: the provider's full resource name (`GCP_WORKLOAD_IDENTITY_PROVIDER`) and the service account's email address (`GCP_SERVICE_ACCOUNT`).